**What's the PLAN.md file in Anthropic's single agent loop kit for?**

In Anthropic's single-agent-loop-kit GitHub repository, `skill/templates/PLAN.md` is a fill-in template titled "Single loop plan". You use it to track a move from a multi-agent system, such as a router in front of specialist subagents, toward one agent loop. The header records the audit date and the repo and commit, with "not a git repo" as the entry when there is no repository. Eight sections follow in this order: Status, Verdicts, Prompt notes, Evals, Worklist, Changes, Open questions for owners, and "Left as it is, and why". The kit itself is a reference implementation that is not maintained and does not accept contributions.